After restructuring the prompts of a market-research assistant so that repeated material gets reused, a team wants proof that the change worked. They also want to see how much the assistant searches the web. Their own logs keep only one total per request.

The usage endpoint `/v1/organizations/usage_report/messages`, part of the legacy Usage and Cost API for Claude Console organizations, measures four kinds of tokens: uncached input, cached input, cache creation and output. Comparing cached with uncached input before and after the change shows how prompt caching is being used. The same endpoint tracks usage of server-side tools such as web search, which answers the second question. The team calls it with an Admin API credential and a date range in `starting_at` and `ending_at`. For a new integration, Anthropic recommends the beta Usage and Cost Analytics API.